**`environment_variable` vault credentials depend on Anthropic-managed egress**

`environment_variable` is a vault credential type in Claude Managed Agents (beta) whose secret is substituted at Anthropic-managed egress, the point where traffic leaves the container. That mechanism works in `cloud` environments. It is not yet supported in `self_hosted` environments: egress there belongs to you, so Anthropic has nowhere to substitute the secret. The alternatives for a self-hosted sandbox are MCP credentials or a host-side custom tool.